**Q: Claude Fable 5.2 gets fast mode in our Messages calls on Claude Models on Google Cloud (Anthropic managed). If we move the workload to Managed Agents there, does it keep fast mode?**

It loses it. The two surfaces have different model lists on Claude Models on Google Cloud (Anthropic managed). Messages API requests have fast mode on Claude Opus 5.5, Claude Fable 5.2 and Claude Mythos 5.2. Managed Agents has it on Claude Opus 5.5 only. To keep fast mode, either leave Claude Fable 5.2 on the Messages API or run the managed agent on Claude Opus 5.5.

For Claude Opus 5.5 on a plain Messages request, one field turns it on, and the `fast-mode-2026-02-01` beta flag is left out:

```json
"speed": "fast"
```